**Q: We already buy most of our services through a cloud vendor. I take it a Claude account is the only way to use Claude?**

No, there is a second option. Anthropic's Claude product overview says you can use a Claude account or your own cloud provider. It names three platforms through which an organization can access Claude: Amazon Bedrock, Gemini Enterprise Agent Platform and Microsoft Foundry. The overview lists this choice under the heading "Stay in control," together with permissions control, access controls and the administrative tools for Team and Enterprise plans. If your organization uses one of those three platforms, it is a listed route to Claude.